**A message too big to return still appears**

If a single message in a local session (one run on a user's machine) exceeds the per-message size bound, the Claude Enterprise Compliance API keeps the message in the transcript and leaves its `content` array empty. Its `provenance.reason` reads `oversize`. Content that aged past retention is reported the same way under `retention_elapsed`, and the remaining reasons are `not_captured`, `client_aborted` and `cmek_key_revoked`, the last of which is reserved and not currently returned. All five belong to one `provenance.type`, which is `content_unavailable`.